**The AI-ASSISTED DRAFT label**

`[AI-ASSISTED DRAFT — requires student analysis and attorney review]` is the baseline label of Claude for Law School Clinics, the `legal-clinic` plugin in Anthropic's claude-for-legal repository. The plugin applies it to every output. It is a review label for people inside the clinic and is not part of client-facing content, so it must be stripped before anything goes out.